**Someone told me Claude Code was the thing people at Syracuse University asked for most, but that only IT had it at first. True?**

That matches what Jeff Rubin, Syracuse University's Senior Vice President and Chief Digital Officer, said in Anthropic's customer Q&A. Asked what was next for Syracuse, he called Claude Code "the number one request we get from our community every single day." At the time of the interview, the university had just turned on Claude Code for its IT staff as a pilot. Rubin described the uptake among them as immediate.